"If we give Anthropic a key, do we still get to manage it?" The question comes from the lead engineer of a warehouse inventory assistant built on Claude Platform. His team rotates keys on a schedule, reviews logs of key use, and wants the ability to cut off access on its own.

With customer-managed encryption keys (CMEK), the key lives in the company's own AWS KMS, Google Cloud KMS, or Azure Key Vault and stays under the company's control while Anthropic uses it to encrypt certain data at rest. The team can rotate the key, audit its use, and remove Anthropic's access to it. Those controls have consequences. Within about an hour of the key being disabled, Anthropic can no longer decrypt the data it protects, and if the key is deleted, Anthropic can't recover that data.